# Design note: where secrets live in self-hosted Claude Managed Agents sandboxes

Self-hosted sandboxes for Claude Managed Agents run agent commands in Kubernetes pods, one pod per session. The design keeps each secret in a specific place.

**Environment key.** It stays in a single pod, `cma-dispatcher`. That pod polls the environment's work queue and gives each session a sandbox pod. No sandbox pod ever sees the key.

**Work secret.** This is what a sandbox pod receives from the dispatcher, over TLS. It embeds a short-lived session token.

**Pod identity.** The pod's `fetch` container authenticates with either a service-account token scoped to the dispatcher (upstream Agent Sandbox controller) or a nonce, meaning a random value made for one sandbox alone (GKE add-on).

**Nonce storage.** The dispatcher holds nonces in memory and nowhere else. A restart therefore invalidates all earlier nonces. Sandboxes that already exist are not handed work on the strength of an old one: each first gets a new nonce or is replaced.

**What the network layer does not do.** NetworkPolicy in Kubernetes selects whole pods and so treats the containers of a pod alike. Since `fetch` connects to the dispatcher's port, a command that the agent runs in the `worker` container can connect to it too. The boundary is the credential: the dispatcher answers with a work secret only when the request carries the token or the nonce, and the `worker` container holds neither of them.